**Is the `workflow` scope warning in `/web-setup` safe to ignore?**

*While connecting GitHub for Claude Code cloud sessions, I got a warning that my GitHub CLI token doesn't have the `workflow` scope. Can I just proceed?*

You can continue, but there's a catch: GitHub can reject some pushes made with that token. Pushes that change GitHub Actions workflow files are one example. If you expect Claude to touch those files, add the scope. Run this in your shell:

```bash
gh auth refresh -s workflow
```

Afterwards, run `/web-setup` again inside the Claude Code CLI. That second run is part of the fix, since `/web-setup` is the step that sends your `gh` token to your Claude account.